Halfway through building a Zoom support integration for an insurance broker's site, Grace realizes the project has grown. She now has to handle sign-in, the client wants a shared browsing feature, and she would like a quick check to run before launch.

The `contact-center/web` skill in the partner-built Zoom plugin for Claude (Anthropic's knowledge-work-plugins repository) covers the Zoom Contact Center SDK for Web and chains to three sibling skills for neighbouring topics:

- In-client app APIs and auth flows: `../../zoom-apps-sdk/SKILL.md`
- Identity and OAuth: `../../oauth/SKILL.md`
- The cobrowse workflow: `../../cobrowse-sdk/SKILL.md`

Grace's sign-in question goes to the `oauth` skill and the shared browsing request goes to `cobrowse-sdk`. If the work extended to an app inside the Zoom client, `zoom-apps-sdk` would be the one to read. For the pre-launch check, the skill's own `RUNBOOK.md` is a 5-minute preflight and debugging checklist.